**Q: I need to pull one plugin from our Claude Desktop on 3P marketplace. Do I have to delete the whole marketplace?**

Not in Claude Desktop 19.28495.1 or later. Take the plugin out of `marketplace.json`, the catalog file. After a device fetches the new file, sessions in the Claude tab stop loading that plugin, and they load it again if you list it again. Note that a plugin you took out earlier stops loading when the device updates to that version.

To remove the entire marketplace, delete its entry from `allowedPluginMarketplaces`. On the next sync, Claude Desktop unregisters the marketplace and uninstalls its plugins.